Undecided, approved, and declined or withdrawn are the outcomes a platform can see for a customer it marked for Enterprise Frontier Safeguards (EFS). They appear as `pending`, `active` and `rejected`, in that order. A second mark has no effect on a rejection. An approval lets the platform proceed only after two features, `storage` and `human_review_exemption`, have also become `active`. The user profile field that holds the decision is `programs.efs.status`, which C# and Go call `Programs.Efs.Status`.